# Four mistaken beliefs about Claude API latency

**"A large cache saving means a visibly faster response."**
Prompt caching, with static content placed first, is the opening move when a long prompt is read again on every call, and trimming or deferring unused input follows it. The benefit in dollars and the benefit in seconds are separate, though. With a short prompt, the bill can drop a lot while the time gain stays too small to see. Placement matters too: a dynamic value above the cache breakpoint, the point where the cached prefix ends, reads cold.

**"Streaming makes the task shorter."**
Streaming is one of several answers to silence before the first visible output. The others are the thinking display, a status line or a spoken holding phrase, and no thinking up front. Their main effect is on how long the wait feels, and much less on how long it lasts. A display setting can even delay the first text.

**"Switching to a faster model finishes the work faster."**
A faster model isn't automatically a faster task. When the current model looks larger than the task needs, sweep model and effort together on the project's eval and let the results decide. Treat the move as a migration.

**"A job speeds up in proportion to how much runs in parallel."**
For a job that must finish sooner, running independent tasks concurrently helps until rate limits become the bound. The other lever, putting several items in one request, changes what the model reads, so answers may shift and the eval has to confirm that quality held.

To test any of these on a real workload, time the existing setup alongside the change in a single run, because latency varies with traffic load and time of day.